`disabled` for Claude Opus 5 and Claude Haiku 5.5, `between_tools` for Claude Sonnet 5.5, and never above `high` effort: that mapping does not vary with where Claude is hosted. It is identical on Microsoft Foundry, on the Google managed and Anthropic managed forms of Claude Models on Google Cloud, on Claude Platform on AWS, on Amazon Bedrock (bedrock-runtime), on Amazon Bedrock and on the Claude API. These are the `thinking.type` values for turning off thinking, a feature that is stable on all of those platforms.